`partitionInfo[]` in a Snowflake SQL API v2 response has one entry per result partition. Partition 0 is returned inline with the `200`, and the rest are fetched with `?partition=N`. The snowflake-api skill in Anthropic's claude-tag-plugins repository notes that partition responses after the first are gzip-compressed (`Content-Encoding: gzip`) and contain only `data`, with no metadata. Partitions are immutable and can be fetched independently for 24 hours.

```json
"partitionInfo": [
  {"rowCount": 1000, "uncompressedSize": 524288},
  {"rowCount": 234,  "uncompressedSize": 122880}
]
```